**Q: My Claude agent makes a long chain of tool calls, and users just stare at a spinner. Can it reason between calls, and can I show people what it's up to?**

Three thinking features on Claude Platform cover this. Interleaved thinking handles the reasoning: Claude thinks between tool calls, considering each result before it acts.

The other two give you something to display. Progress updates are short notes that Claude writes between tool calls. They come back as text, and the reasoning itself stays hidden. Thinking titles are short status lines that say what Claude is working on, and they are streamed while it thinks. So titles cover the time spent thinking, and progress updates arrive between one tool call and the next.